**We're weighing a move to self-hosted sandboxes for Claude Managed Agents. What security work would we take on, and what stays with Anthropic regardless?**

In every environment, self-hosted or not, Anthropic secures the parts it runs: session and work queue integrity, multitenant isolation, and agent-context minimization.

Self-hosting, which is in beta, adds these to your plate:

- Hardening the sandbox image and runtime, which Anthropic does not inspect.
- Controlling network egress through your VPC and firewall rules.
- Storing and rotating the environment service key, `ANTHROPIC_ENVIRONMENT_KEY`.
- Isolating untrusted workloads.
- Limiting the permissions that tools run with.
- Retaining, redacting, or deleting logs and session content in your environment.
- Cleaning up memory store copies left under `/mnt/memory/` when a worker exits without running its teardown.